**Review of shell commands in Manual mode**

Manual mode in the Claude tab of Claude Desktop 19.39161.1 or later asks the inference provider, such as Amazon Bedrock Mantle, to review Claude's shell commands and the sub-agents that Claude starts, even where `autoModeEnabled` is `false`. Scheduled task runs and chats with advanced file analysis on are included. No Claude Desktop setting turns the review off. Each request of such a session describes it with details such as folder paths and a user name. On Claude 3 models, Claude Opus 4 and 4.1, and Claude Sonnet 4 and 4.5, the main conversation doesn't ask for it.